"We use Claude on Google Cloud" is all that the handover email says to the new Go developer of a weather-briefing app for sailors. She finds two similar imports in the Anthropic Go SDK and has to pick one.

The choice depends on who manages the offering, so she asks which one the company uses. For Claude Models on Google Cloud (Google managed), the package is `github.com/anthropics/anthropic-sdk-go/v2/vertex`. It offers `vertex.WithGoogleAuth(ctx, region, projectID)` and `vertex.WithCredentials(ctx, region, projectID, creds)`, the second of which takes a credentials argument.

For Claude Models on Google Cloud (Anthropic managed), the package is `github.com/anthropics/anthropic-sdk-go/v2/googlecloud`. A client is built with `googlecloud.NewClient(ctx, cfg)`, where `cfg` is a `googlecloud.ClientConfig` value. That client is in beta. If the answer is "Google managed," she imports `vertex`; if it is "Anthropic managed," she imports `googlecloud`.